**Q: We run staging and production as separate Google Cloud projects, both using Claude Models on Google Cloud (Google managed). Can I take a Resumable Messages token from one project and finish the turn in the other?**

No. A resumption token, the value that lets a later request continue a paused turn in the Resumable Messages beta, works only within the scope that received it. The general rule names the organization and workspace as that scope. On the Google-managed platform, the Google Cloud project fills both roles, so a token returned to your staging project is usable only from staging, and one returned to production only from production.

Send the resuming request from the project that got the token, and do it in time: a resumption token expires 24 hours after the response that returned it.